**Does Hermoso do anything for websites, or just ads?**

Websites are part of it too. According to its listing in the Claude plugin marketplace, the Hermoso plugin lets you put your own website live from Claude, with your domain, email forwarding and payments. The listing adds a second step for that site: getting it "found in search engines and AI answers." These website tasks appear alongside the plugin's advertising and social functions, such as managing your own Meta, Google Ads and TikTok campaigns and scheduling your own posts.